# Worked example: tracking advisor validity through four executor changes

An agent uses the Claude advisor tool (`advisor_20260301`, in beta with header `advisor-tool-2026-03-01`), where the executor model runs the task and the advisor model supplies strategy. The team changes the executor in stages and checks the advisor each time.

**Stage 1: Claude Sonnet 4.6 executor, Sonnet 4.6 advisor.** The pair is valid. `claude-sonnet-4-6`, like Claude Haiku 4.5, has the broadest set, 17 advisors: Mythos and Fable 5.2, 5.1 and 5 (six models), Opus 5.6, 5.5, 5, 4.8, 4.7 and 4.6 (six), Sonnet 5.6, 5.5, 5 and 4.6 (four), and Haiku 5.5.

**Stage 2: executor becomes `claude-opus-4-6`.** The set drops to 16, and the one model lost is Sonnet 4.6. The team switches its advisor to Claude Sonnet 5, which Opus 4.6 accepts.

**Stage 3: executor becomes `claude-opus-4-8`.** Three more models drop out: Sonnet 5, Haiku 5.5 and Opus 4.6. The 13 that remain are the six Mythos and Fable models, Opus 5.6, 5.5, 5, 4.8 and 4.7, and Sonnet 5.6 and 5.5. A `claude-opus-4-7` executor would give the same result. The team now picks Opus 4.7 as advisor.

**Stage 4: executor becomes `claude-sonnet-5-5`.** Opus 4.8 and 4.7 leave the set, although Sonnet 5.5 could have advised either of them at stage 3. Eleven advisors are left: the six Mythos and Fable models, Opus 5.6, 5.5 and 5, and Sonnet 5.6 and 5.5. The final request fragment is:

```json
{
  "model": "claude-sonnet-5-5",
  "tools": [
    {"type": "advisor_20260301", "name": "advisor", "model": "claude-opus-5-5"}
  ]
}
```

`claude-opus-5-5` was valid at all four stages.